An event-planning agent keeps one long conversation going per wedding, and its Claude API requests sometimes run compaction, a step performed on the server during the request. The developer's cost tracker copies only the top-level token counts from each response's `usage` object and treats them as the whole request.

For requests with a server-side step, those top-level counts should not be read alone. The Claude API itemizes the tokens of a step such as compaction under `usage.iterations`. Accounting for the request properly means going through the entries in `usage.iterations` and summing them.

The practical fix is to log the entire `response.usage` object, including `iterations` when it is present, and to have the tracker add up the iterations for those requests. A token profile built on the summed figures is a sounder basis for deciding which cost levers to pursue on this agent.